Administration is the Claude Code topic that covers managed settings and policy. It is the place to look if you're introducing Claude Code across a team. Billing is a separate topic: costs and usage explains how the work done in Claude Code is billed on your plan.